**I figured Anthropic just emails us when the EFS review ends, so I can ignore the portal until then?**

Keep checking it. The application's page in the Verification Portal shows when to expect a decision on Enterprise Frontier Safeguards (EFS, in beta), plus anything you need to answer or try again. Anthropic does email the decision, but on Claude Platform on AWS and Claude Models on Google Cloud (Anthropic managed) that email might not reach you, so the portal is your backstop.

The wait, which can last several weeks, is also useful time. If you plan to accept the EFS terms, start preparing for the program requirements now, because meeting them can take a while.